**Allowed, denied, or merely observed: reading a new agent proxy rule**

A Claude Code agent proxy rule can allow a matching outbound request, deny it, or require approval. Separately, the rule may be enforced, only observed, or switched off. The Compliance API reports the first choice as `"allow"`, `"deny"` or `"require_approval"` and the second as `"enforce"`, `"shadow"` or `"disabled"`, and either one can instead be `"unspecified"`. On the `ccr_agent_proxy_rule_created` activity from `GET /v1/compliance/activities`, these are the `action` field and the `mode` field respectively.